Olu copied a mod he liked, changed its behavior, and kept the original's name. Both plugins are enabled in Claude Code. His edits never take effect, no matter how often he restarts.

The debug log explains it. A line starts with `hooks module`, the mod's name and `not loaded:`, followed by:

```text
another plugin of that name loads first
```

This Claude Code refusal means another enabled plugin has the same name as his mod and holds the name. As a result, his mod's hooks module doesn't load, so none of his changes run.

The problem is the name clash between two enabled plugins. Olu's next step is to find the other enabled plugin sharing the name, which here is the original he copied. In an interactive session, he gets the debug log by starting with `claude --debug`.